Row counts in a spreadsheet are how a beekeeping-supply shop currently watches its Access Transparency events: if the weekly total never drops, the developer assumes nothing went missing. A count cannot reveal an entry that was rewritten.

The tool for this job is `axt-verify`, Anthropic's open-source verifier, published at github.com/anthropics/axt-verify. It checks that no Access Transparency event was removed or altered after it was committed to the organization's transparency log, an append-only, cryptographically signed record of those events. The log is in beta and is part of Access Transparency, which is available to eligible customers.

`axt-verify` is a single Go binary, and the shop runs it on its own infrastructure. Installing it needs Go 1.27 or newer:

```bash
go install github.com/anthropics/axt-verify/cmd/axt-verify@latest
```